Deficiency aggregation, in the audit-support skill of Anthropic's finance plugin, is the analysis of control deficiencies in combination, because deficiencies that are not significant individually may be significant together. The skill gives four steps. First, identify all deficiencies in the same process or affecting the same assertion. Second, evaluate whether their combined effect could result in a material misstatement. Third, consider whether deficiencies in compensating controls exacerbate other deficiencies. Fourth, document the aggregation analysis and its conclusion.